Marcus moved his company's webinar page over to the Component View of the Zoom Meeting SDK Web, where the client object handles events through `client.on()`. He copied his old event names across, and now the attendee list never updates when people arrive or leave.

Component View uses its own event names, according to the troubleshooting guide in the partner-built Zoom plugin, and callbacks registered with the other names never trigger. Three replacements apply: `'connection-change'` takes the place of `'onMeetingStatus'`, `'user-added'` takes the place of `'onUserJoin'`, and `'user-removed'` takes the place of `'onUserLeave'`.

```javascript
client.on('connection-change', callback);  // Not 'onMeetingStatus'
client.on('user-added', callback);          // Not 'onUserJoin'
client.on('user-removed', callback);        // Not 'onUserLeave'
```

For his attendee list, Marcus needs `'user-added'` and `'user-removed'`.